Over a semester, a robotics PhD student named Lena has started Claude Code on several lab machines, authenticating with her Claude account each time. She keeps a sticky note of which machines she used, and she knows that it is incomplete.

Her account settings can replace the note. Someone who used a Claude account to authenticate into Claude Code can see those sign-ins in Settings > Account, where they are listed with the account's other sessions, and can log out of them there. Lena can review the Claude Code entries and end them while staying signed in elsewhere. If the sign-ins aren't listed in Settings > Account, she manages her authorization tokens in Settings > Claude Code instead, where the trash can icon removes a token and logs her out of Claude Code.